"How did it get that number?" A senior accountant who signs off on his team's work asks this of any figure a software assistant hands him, because he may need to trace it back to the records. Ember AI, the Claude-powered chat interface in Campfire's accounting platform, is described as answering that need.

According to Anthropic's case study of Campfire, Ember does three things beyond giving a result. It explains its logic and reasoning, it shows its work, and it provides source data. The case study calls this a critical requirement for accounting professionals. For the senior accountant, that means a reply from Ember comes with the reasoning and the underlying data he can review. This fits Campfire's stated aim of faster monthly closes while maintaining accuracy and auditability.